The crm-autopilot skill in Anthropic's Small Business plugin tests three deal fields against one customer email in its fictional cleanup example. The next step reads "send pricing," but the email shows pricing was already sent and confirmed, so an update is proposed. The close date is May 15, while the customer writes "should be mid-June," so June 15 is proposed. The amount of USD 18K matches the email's 50 seats at USD 360, so it gets no action.